A warehouse-scheduling tool took its server down for an hour of maintenance, assuming agent notifications would pile up and arrive afterward. Several sessions now show outdated statuses.

Claude Managed Agents webhooks (beta) are not a durable log. For each endpoint and event, Anthropic makes up to three delivery attempts, spaced by jittered exponential backoff of between 5 and 120 seconds. Once the final attempt fails, the event is dropped. It is not queued for later, and nothing signals that it was lost.

An application that must observe every transition has to reconcile through the API by listing or fetching the resource. For the stale sessions, the tool can refresh each known ID with the Python SDK, where `session_id` comes from its own records:

```python
import anthropic

client = anthropic.Anthropic()
session = client.beta.sessions.retrieve(session_id)
```